**I'm skeptical of personality tools. Isn't the advice from Cloverleaf in Claude just stereotyping people by type?**

Cloverleaf says otherwise. Among the key features of its Claude integration, it lists "Guidance grounded in validated assessment data, not stereotypes." The data in question comes from personality and strengths assessments that a team has already taken, including DISC, 16 Types, Enneagram and Motivating Values. Cloverleaf also describes the resulting guidance as specific and behavior-based. Bear in mind whose statement this is: the word "validated" and the contrast with stereotypes are Cloverleaf's own claims about its product, made in its Claude marketplace listing.